**Before I build on it: does my model support switching `effort` via an in-conversation system message so the Claude API cache stays warm?**

Check it against this list: Claude Fable 5.2, Claude Mythos 5.2, Claude Fable 5.1, Claude Mythos 5.1, Claude Opus 5.6, Claude Opus 5.5, Claude Opus 5, Claude Sonnet 5.6, Claude Sonnet 5.5 and Claude Haiku 5.5 (thinking on only). The feature is in beta, behind `mid-conversation-output-config-2026-07-01`. On those models, rather than editing the top-level `effort` setting, which invalidates the messages cache, you append a system message to `messages[]` after the cached prefix:

```json
{"role": "system", "content": [], "output_config": {"effort": ...}}
```

Replace `...` with the effort value you want.